**Two services, same `jti_reused`, one fix?**

*Service A calls our identity provider directly for a JWT. Service B reads one from a mounted file. Both hit `jti_reused` against the Claude API. Do I patch them identically?*

They need different fixes. Workload Identity Federation treats an identity token with a `jti` claim as single-use by default, so every exchange needs a JWT that has never been exchanged. How you guarantee that depends on where the token comes from.

Service A fetches its own tokens, so it should mint a fresh JWT for each exchange, retries included, instead of reusing a cached one.

Service B relies on `ANTHROPIC_IDENTITY_TOKEN_FILE`, which the Anthropic SDK rereads on every exchange. Rotate the token in that file well within the minted Anthropic token's lifetime, so a new one is waiting before each refresh.